During testing, a QA analyst taps links inside an embedded Zoom chat assistant and files a question: should every link stay inside the app, or should the phone's own browser take some of them?

According to the samples validation in the Zoom plugin's virtual-agent skill, found in anthropics/knowledge-work-plugins, Zoom's Virtual Agent Android and iOS samples do not send all links to one place. They apply a WebView URL policy, meaning a rule for URLs met in the app's embedded web view, that is split between in-app browsing and the system browser.

The analyst's test plan should therefore cover both destinations. To see how the split is coded, the developers can read zoom/virtual-assistant-android-sample and zoom/virtual-assistant-iOS-sample, where the validation confirmed this pattern.